**Listing Claude Enterprise members in Python**

*Python snippet to list everyone in our Claude Enterprise org? What fields come back?*

With your Enterprise Admin API key in `ANTHROPIC_API_KEY`, call the Admin API's member list through the Python SDK. Members arrive newest first.

```python
client = anthropic.Anthropic()

users = client.organization.users.list(limit=20)

for user in users:
    print(f"{user.id}: {user.email} ({user.role})")
```

The underlying JSON response puts member objects in a `data` array, next to the paging fields `has_more`, `first_id` and `last_id`:

```json
{
  "data": [
    {
      "type": "user",
      "id": "user_01AbCdEfGhIjKlMnOpQrSt",
      "email": "jane@example.com",
      "name": "Jane Smith",
      "role": "user",
      "added_at": "2026-06-12T09:14:03Z"
    }
  ],
  "has_more": false,
  "first_id": "user_01AbCdEfGhIjKlMnOpQrSt",
  "last_id": "user_01AbCdEfGhIjKlMnOpQrSt"
}
```

Each member therefore has six fields: `type` (the value `"user"`), `id`, `email`, `name`, `role` and `added_at`. Listing members uses the `read:members` scope.